Before each release, the engineer behind a dental practice's intake assistant guesses which Claude API features are safe for patient details by asking colleagues. The practice has HIPAA readiness enabled, so written answers exist.

The signed Business Associate Agreement (BAA) is the official source of truth for which features are covered. This holds whether the organization accepted the standard BAA in the Claude Console or negotiated a custom one through sales. Before sending protected health information (PHI) through a feature, the engineer checks the BAA and then:

* The HIPAA Implementation Guide at `trust.anthropic.com/resources`, which shows covered features and gives detailed configuration and compliance requirements.
* Anthropic's feature eligibility table, which shows whether each feature in it is eligible for HIPAA readiness.
* The PHI handling guidelines, for features that restrict where PHI can appear. For example, JSON schema definitions for structured outputs must not include PHI.